**`expect` inside a stub or hook passed to `on`**

An `expect` call can sit inside a stub or hook that a Claude Code mod test registers with `on`. A stub is a function that answers an event or call in Claude Code's place. If that `expect` fails and the function is a plain function rather than an async generator, the whole test fails. The engine skips the hook, and the failure output identifies it with text such as `in the test's store.set hook`.

```typescript
on('store.set', ($, e) => {
  expect(e.key).toBe('count')
  return { value: undefined }
})
```